**Looking up a Linear team without its UUID**

An agent that knows only a Linear team's key does not need the UUID to read that team. Passing the key as the `id` argument works, so the call below returns the team keyed `ENG`. To see every team instead, the list field is `teams(filter, first)`. Creating, changing and removing teams go through `teamCreate(input)`, `teamUpdate(id, input)` and `teamDelete(id)` respectively. These operations are documented for Linear's GraphQL API in the linear-api skill of Anthropic's claude-tag-plugins repository.

```graphql
team(id: "ENG")
```